**Q: I've used slash commands in Claude Code for ages. Aren't skills the same thing? I figure I still have to type something to trigger one.**

They differ in how they start. A slash command needs you to type it explicitly. A skill has no such requirement: Claude applies it automatically once it recognizes the situation. Each skill's `SKILL.md` file includes a description, and Claude Code compares your request with those descriptions and activates whichever skills match. With a skill named `pr-review` whose description covers reviewing pull requests, you can simply ask Claude in ordinary words to review a PR, and the skill is applied without a typed command.